An organization that lets Claude act on files and tools may want to decide which teams have access, how much can be spent and which departments can use which tools. Anthropic gives admins in Teams and Enterprise settings all three controls. It also sends activity through OpenTelemetry to the organization's security information and event management system, or SIEM. These provisions are part of Claude Cowork.